A default workspace comes with every Claude Platform organization and is permanent: it cannot be deleted, archived or renamed. Like other workspaces, which divide an organization's API usage, it has an ID with the `wrkspc_` prefix. The Usage and Cost Analytics API reports the default workspace's usage and costs under that ID, whereas reports from the legacy Usage and Cost API show `null` for its `workspace_id`.